# Reverse design: from the JSON you want to a Claude PHP SDK structured outputs class

Start with a description of the data. A recipe needs a title, a serving count, a rating, a vegetarian flag and a list of steps, and it may have a chef's tip. Structured outputs makes Claude return JSON that follows a schema, and the Claude PHP SDK infers the schema from native PHP 8 property types, so each requirement translates into a declaration.

| You want | Declare |
| --- | --- |
| `"string"` | `string` |
| `"integer"` | `int` |
| `"number"` | `float` |
| `"boolean"` | `bool` |
| `"array"` | `array` |
| Nested object | A class implementing `StructuredOutputModel` |
| Optional field | `?type` |

```php
use Anthropic\Lib\Concerns\StructuredOutputModelTrait;
use Anthropic\Lib\Contracts\StructuredOutputModel;

class Step implements StructuredOutputModel
{
    use StructuredOutputModelTrait;

    public string $instruction;
}

class Recipe implements StructuredOutputModel
{
    use StructuredOutputModelTrait;

    public string $title;
    public int $servings;
    public float $rating;
    public bool $vegetarian;
    public ?string $tip;

    /** @var Step[] */
    public array $steps;
}
```

Only `$tip` is optional. The other five properties of `Recipe` are non-nullable, which makes them required.

The list of steps needed one extra decision. An `items` schema, the part that describes array elements, is added only when the element type is a nested `StructuredOutputModel`. A plain list of strings marked `string[]` would be emitted as an unconstrained `{"type":"array"}`, and `int[]` behaves the same way. Wrapping each instruction in `Step` gives the elements a schema. The attribute `#[Constrained(itemClass: Step::class)]` is an alternative to the docblock shown above.